**Requests that skip the agent proxy in Claude Code cloud sessions**

The agent proxy, which commands such as `curl` send requests through in Claude Code cloud sessions, doesn't see all outbound traffic. Requests to some package registries, including npm and PyPI, skip it, as do requests to some content delivery networks (CDNs). As a consequence, removing access to one of these hosts from an environment might not cut off sessions that already exist.